A pharmacist helping to plan a trial does not expect the new formulation to beat the current one. She only wants to show that it does no worse, and she needs to say so when the enrollment number is calculated.

The clinical-trial-protocol skill in Anthropic's anthropics/healthcare GitHub repository offers two study designs in Step 4. It defines superiority as showing that the intervention is better than control, and non-inferiority as showing that the intervention is not worse than control. Superiority is the default for its sample size calculation, so she must choose the other design explicitly. Claude's prompt, for both continuous and binary endpoints, includes this line:

```
Your choice (superiority/noninferiority, default: superiority): ___
```

She answers `noninferiority`, spelled without a hyphen, and the choice is passed to `scripts/sample_size_calculator.py` through the `--design` option.